A QA analyst named Dana reports that the team's test dashboard opens, but its live tables stay empty. Others in her organization see data.

The dashboard is a Claude Code artifact, a live page on claude.ai that calls MCP connectors, by default through the viewer's account. Two causes on the viewer's side are worth checking:

- **She hasn't connected the connector.** She can add it at claude.ai/customize/connectors, then reload the page.
- **She declined the permission ask.** claude.ai asks before the page's first connector call, and a denial lasts for the rest of that page load. Reloading the page brings the ask back.

Connector calls from artifacts need Claude Code v2.1.209 or later and are available on Pro, Max, Ultra, Team, and Enterprise plans.